**Three people, three sizes of off switch**

At a regional charity on a Claude Team plan, the director wants to pause Claude's link to Outlook and SharePoint during a reorganization. The IT volunteer would rather remove only Teams messaging. A fundraiser just wants mail left out of one brainstorming conversation.

Claude's Microsoft 365 connector has a control for each:

- **Everything off:** disabling the connector in Claude organization settings is a complete shutdown of its access.
- **Specific capabilities off:** revoking the matching permissions in the Microsoft Entra Admin Center disables them. Revoking ChatMessage.Send, ChannelMessage.Send and Chat.Create, for example, blocks Claude from sending Teams messages.
- **One chat:** a person can selectively toggle off the connector's tools during that chat.

Tenant-wide Entra changes skip people who hold individually granted permissions.